# Feature spec review: a file panel for an app built on self-hosted Claude Managed Agents

A team drafted a file panel for an app whose users share floor plans and spreadsheets with an agent. The backend is a self-hosted Claude Managed Agents server with the Files API turned on. That API is in preview, and client requests carry the `self-hosted-files-2026-12-09` beta, which is sent only to the self-hosted server. The review covered four proposed controls.

**"Show this plan to the agent": approved with a change.** The draft uploaded the image again for each message. One upload is enough: the app keeps the file's ID and places it in an `image` block, or a `document` block for a document, whenever a message needs it. The server adds the file to that session's model requests, and the ID can be reused in other sessions.

**"Let the agent edit my spreadsheet": reworded.** Attaching the file as a session resource puts it in the agent's sandbox under `/mnt/session/uploads`, provided that sandbox copying is on. The file is read-only there. The agent can read it and write a revised copy under `/mnt/session/outputs`, a directory that the server itself tells the agent about.

**"Download" on every row: limited.** The button can appear for files that the agent wrote under `/mnt/session/outputs`. It cannot appear for the user's own uploads, since clients aren't able to download those.

**"List", "details" and "delete": approved.** Clients can list files, read their metadata and delete them, so these controls need no change.